**Q: Tidio and Claude: what are the headline results?**

Anthropic's customer story about Tidio, the e-commerce customer service platform, reports three main numbers. Tidio automated 71% of its own customer support across its live chat and email channels. Adoption of Lyro, Tidio's Claude-powered AI agent, grew by 700% in one year. More than 2 million customer conversations were resolved through AI automation. The 71% describes Tidio's in-house support operation, not the businesses that use Lyro; for those e-commerce businesses, the story gives a separate figure of up to 90% of inquiries resolved automatically.